# Decision Guide: Does Claude Managed Agents Match Your Data Handling Terms?

Claude Managed Agents (beta on every model) runs Claude as an autonomous agent in sessions, which are running agent instances that each perform a task. These questions show how its data handling lines up with Zero Data Retention (ZDR) and HIPAA.

**What does the service keep?** It is stateful by design. Sessions run for a long time and resume cleanly after pauses, and the service stores conversation history, sandbox state and outputs server-side.

**Is it eligible for ZDR?** Not currently, and the server-side storage is the reason. A single exception exists: self-hosted Claude Managed Agents under Legacy ZDR. In that arrangement the whole Managed Agents service runs on your infrastructure and you store the data yourself.

**Can a HIPAA Business Associate Agreement (BAA) cover it?** Not at present. The ineligibility extends to all Managed Agents sub-features.

**Which endpoints carry this status?** The not-eligible status for ZDR and for HIPAA applies to three endpoints:

- `/v1/agents`
- `/v1/sessions`
- `/v1/environments`

**Who controls the stored data?** You do. Transcripts persist until you delete them. Through the API you can delete sessions at any time, and you can separately delete files that you uploaded.

| Term in question | Status of Claude Managed Agents |
| --- | --- |
| ZDR | Not eligible, except self-hosted Managed Agents under Legacy ZDR |
| HIPAA BAA coverage | Not eligible, for all sub-features |
| Deleting stored data | Sessions and uploaded files can be deleted through the API at any time |